To evaluate a prompt for Claude systematically, a developer can generate a test dataset and use an automated grading system. To write the prompt itself, the developer can apply XML tag structuring, example-based learning and clear directive formulation. Both skill sets, prompt evaluation workflows and prompt engineering techniques, are taught in the Claude Academy course "Building with the Claude API", which is retiring soon.